**`ANTHROPIC_CUSTOM_MODEL_OPTION`**

`ANTHROPIC_CUSTOM_MODEL_OPTION` is an environment variable that adds one custom entry to the `/model` picker in Claude Code. The built-in aliases stay in place, which makes the variable useful for testing a model ID that Claude Code doesn't list by default. In the picker, the custom entry follows the built-in entries, and any `modelPicker` rows that you append come after it. For several models in your own order and under labels you choose, set `modelPicker` instead.